Deny is the right answer to a paused tool call in a Claude Managed Agents (beta) run that nobody is watching. An application should never be written to allow every call that pauses. In the Rust SDK, a denial is the `Deny` variant of `BetaManagedAgentsUserToolConfirmationResult`, sent in a tool confirmation event carrying the call's ID.

```rust
use anthropic::types::beta::sessions::events::{
    BetaManagedAgentsEventParams as UserEvent,
    BetaManagedAgentsUserToolConfirmationResult as Decision,
};

let event = UserEvent::user_tool_confirmation(&call.id, Decision::Deny);
```